**Recognizing a browser call in a response (Anthropic Python SDK)**

A `tool_use` block whose `toolset_name` is `"browser"` is a call to one of Claude's browser actions, and its `name` says which action: `left_click`, `screenshot`, `navigate` or another member of the family. You do not declare these actions one by one. A single `tools[]` entry covers all of them, an arrangement called a toolset, and the toolset for browser control in the Anthropic Python SDK is `browser_toolset_20260801`.